The Activity Feed in Claude's Compliance API records an upload event when a user uploads a file. For Word, Excel, PowerPoint, and PDF files, that event can include the IDs of Microsoft Purview sensitivity labels read from the file. Not every label or upload is covered. Label IDs in the Compliance API were in beta for Claude Enterprise as of December 9, 2026.